Citations, Anthropic's API feature for grounding Claude's answers in source documents, uses the company's standard token-based pricing model, according to the announcement of June 23, 2025. The feature may use additional input tokens to process documents. Users do not pay, however, for the output tokens that return the quoted text itself.